**I assumed the self-test in `drop_block_probe.py` was a free local dry run. Does it actually call the model?**

It does, and you pay for it. The self-test for preserved thinking (the Claude API check that ties each thinking block to the conversation before it, on models such as Claude Fable 5.2) sends three short requests, all billed at the model's normal rates:

1. A mint: a one-turn conversation that produces a thinking block.
2. An honest replay: that conversation sent back unedited as turn two.
3. An edited replay: the same conversation with the first user message changed.

The two replays give you a passing case and a failing case to compare. If you are running it on someone else's behalf, state the cost and get their approval first.